# Worked example: reading two Artifact records

Below are two abridged items from the `data` array of `GET /v1/compliance/apps/code/artifacts`, the Claude Compliance API listing of Artifacts.

```json
{
  "id": "cart_01Tu9VwXyZaBcDeFgHiJkLmN",
  "artifact_type": "code",
  "name": "Team dashboard",
  "published_version_id": "1741803761-9f3a",
  "read_mode": "owner"
}
```

```json
{
  "artifact_type": "claude_docs",
  "name": "Launch plan",
  "published_version_id": null,
  "read_mode": "org",
  "versions": []
}
```

**First record.** `read_mode` states the audience. `owner` means that only the owner can view it, `users` would mean a named set of people, `org` every member of its organization, and `public` anyone on the internet. No non-owner renders this dashboard. `published_version_id` is filled in anyway, reporting that `1741803761-9f3a` would be served if the audience grew. That identifier is the version pinned for non-owner readers if a pin exists, or else the owner's latest. "Team dashboard" is the current title, which might not match that version's title.

**Second record.** The null `published_version_id` and empty `versions` are normal for a Claude Doc, as they are for a Claude Sheet, because those versions hold only the displaying web page. The Doc's text is downloaded with `GET /v1/compliance/apps/code/artifacts/{artifact_id}/content?multi_file_format=zip`, and the same call returns a Sheet's data. `name` still carries the title. It could be a default title or null, and it may differ from the export's first heading, but it is never a version identifier. Only `versions[].name` uses that fallback, for older versions whose title is no longer retained.

**A caution on both.** Moving an Artifact or folder, or sharing or unsharing a folder, can change `read_mode` and leave `updated_at` untouched. List without a time filter to read the current audience.